# Decision guide: certificate failures on a git plugin marketplace

Claude Desktop on 3P uses git to clone a plugin marketplace, the catalog that distributes an organization's plugins. When a certificate blocks that clone, the remedy depends on the cause.

**Rule out one option first.** Setting `http.sslVerify` to `false` doesn't disable verification for this clone. That holds for a setting covering every address and for one scoped to the marketplace's address.

**Is the error `CRYPT_E_NO_REVOCATION_CHECK (0x80092012)` on Windows?** Git couldn't determine whether a certificate has been revoked. A TLS-inspecting proxy that issues certificates without a certificate revocation list (CRL) address is one cause. If you can change the proxy, one fix is to have it include a CRL address that devices can reach.

**Could the host's certificate authority be one that Claude Desktop distrusts?** That depends on where git gets its trusted certificates.

| Git's setup | What Claude Desktop does |
| - | - |
| System-level `http.sslCAInfo` names a certificate file | Gives git a copy without the distrusted authorities |
| Apple's git on macOS | Does the same with git's default certificate file; git still accepts a certificate that macOS trusts |
| Other cases, such as the Windows or Linux certificate store | Leaves git's trust unchanged |

Where git uses the copy, a host whose certificate leads only to a distrusted authority can stop syncing. Plugins that are already installed stay. There are two ways to restore the sync:

- **You can replace the certificate:** give the host one from another authority.
- **You need to keep the certificate:** set `http.<url>.sslCAInfo` in git's system-level configuration to a certificate file that lists the authority.